Go code written for regular Claude Message Batches (bulk, asynchronous Messages API requests) maps onto `client.Beta.Messages.Batches` type by type when a beta feature is required. The beta types include these six:

| Job | Go type |
|---|---|
| Successful result | `BetaMessageBatchSucceededResult` |
| Params for reading results | `BetaMessageBatchResultsParams` |
| Params for polling a batch | `BetaMessageBatchGetParams` |
| Params of a single request | `BetaMessageBatchNewParamsRequestParams` |
| A single request entry | `BetaMessageBatchNewParamsRequest` |
| Params for creating the batch | `BetaMessageBatchNewParams` |

Removing the `Beta` prefix from any of these names gives the type used with `client.Messages.Batches`.